To confirm that statements extracted from a 10-K or 10-Q agree with one another, two equalities are verified year by year: "IS Net Income = CF starting Net Income" and "BS Cash = CF Ending Cash". Here IS is the income statement, BS the balance sheet and CF the cash flow statement. The two items appear in the Data Extraction Checklist of `references/sec-filings.md`, in the 3-statement-model skill of the model-builder plugin in Anthropic's anthropics/financial-services repository.